**How to prepare a business document for AI analysis**

These steps follow an exercise in Claude Academy's AI Fluency for Small Businesses course. The exercise practices the Delegation-Diligence loop, in which you decide upfront what is right to hand to AI (Delegation) and afterward take responsibility for what comes back (Diligence). The full sequence is to choose real data, prepare it safely, and then evaluate and own the result. The steps below cover everything up to opening the AI tool.

1. **Choose one real document that you know.** Pick something you have already looked at and have some familiarity with, such as a sales report, a customer feedback summary, or an inventory list.

2. **Read it and mark what must stay inside.** Flag anything that you wouldn't want outside your business: names, contact details, payment information, and proprietary pricing.

3. **Make a copy and strip the marked details from it.** Replace names with placeholders such as "Customer A" or "Vendor X." Remove exact figures if they aren't needed. Delete contact information entirely.

4. **Write a brief before opening the AI tool.** Take a few minutes to note three things:
   - what you are trying to accomplish;
   - two or three observations or patterns that you already know or suspect from looking at the data yourself;
   - what a useful output would look like, for example a summary, specific trends, or a list of anomalies.

Step 3 treats each kind of detail differently. Names get substitutes, exact figures are removed only when the task doesn't need them, and contact information is deleted outright.

The brief from step 4 is used again when the output arrives. The clearer it is, the easier it is to evaluate what the AI returns.